Sending one user message to Claude Opus 5.6 from Python takes a model ID, a `max_tokens` value and a list of messages. The `content` of a message in a request may take either of two forms, a plain string or an array of blocks. The SDK method that carries these values to the Claude Messages API is `messages.create` on an `anthropic.Anthropic()` client:

```python
import anthropic

print(anthropic.Anthropic().messages.create(
    model="claude-opus-5-6",
    max_tokens=1024,
    messages=[{"role": "user", "content": "Hello, Claude"}],
))
```